A server restart reconnects self-hosted Claude Managed Agents after PgBouncer changes mode without restarting, which is the case when you reload it or your provider manages it. Do it right after the change; otherwise some API requests fail and sessions can stop answering for several minutes.

Kubernetes:

```bash
kubectl -n cma-server rollout restart deployment -l anthropic.com/role=server
```

Docker Compose, in the running stack's directory (the service is `cma-onprem` on 0.15.0 or earlier):

```bash
docker compose restart cma-server
```